**The `code_execution` tool and its four versions**

`code_execution` is the fixed `name` of the code execution tool in the beta Claude Messages API (`POST /v1/messages`). The model calls the tool by that name, and `tool_use` blocks show it. Four versioned `type` values exist for the tool:

- `code_execution_20250522`
- `code_execution_20250825`
- `code_execution_20260120`
- `code_execution_20260521`

Each definition pairs one of these types with the same name, so the version is chosen only through `type`.

```json
{"type": "code_execution_20260521", "name": "code_execution"}
```